**Avoiding a 10-second delay after a hook starts a dev server**

A delay of up to 10 seconds after a Claude Code hook's own process has exited points to a background program whose stdout and stderr were left unredirected. The delay affects hooks that aren't async. Redirecting both streams is one of two steps for a hook that starts a long-running program and leaves it up during the session; the other is putting the program in the background. In Bash, the trailing `&` backgrounds it and `> dev-server.log 2>&1` does the redirect:

```bash
npm run dev > dev-server.log 2>&1 &
```